The Dreams research preview on Claude Platform gained one supported model on November 9, 2026: Claude Fable 5.2, whose model ID is `claude-fable-5-2`. The addition was announced on the same date as the model's launch. Claude Mythos 5.2 launched that day as well, but the Dreams announcement named only Claude Fable 5.2.